Token, configuration and call order are the three things to inspect when a Flutter app cannot get into a Zoom Video SDK session or hangs while trying. JWT generation and expiry need validating, `sessionName` and the join config fields must be valid, and SDK initialization has to be complete before the app calls `joinSession`. These checks appear under "Join fails or stalls" in the Flutter troubleshooting guide of the partner-built Zoom plugin for Claude.